Leo is a graduate student who writes simulation code in VS Code and pays for a claude.ai plan. Twice now he has worried about running out partway through a deadline, and he wants to know how close he is and what is eating into his allowance.

Because he signed in to the Claude Code VS Code extension with a claude.ai subscription, typing `/usage` in the prompt box gives him exactly that view. The dialog displays bars for his plan limits, along with a breakdown of what counts against those limits.

This view is tied to the subscription sign-in. Had Leo signed in without plan limits, for example with an API key or through a third-party provider, the `/usage` dialog would show the session's cost and token usage instead of plan bars.